Through auxi, a plugin in the Claude marketplace, Claude can place team bios, deal tombstones and slides from an organization's content library into an open PowerPoint deck. This capability has a precondition: an admin must first have set up the organization's content library in auxi. Until that setup is done, inserting bios, tombstones and library slides is not available.